Copy, switch windows, paste, repeat: that is how Kenji, a talent coordinator at a hospital group, gets information from his team's tools into a chat with Claude. He would prefer that Claude work with those systems itself, but he wants to decide what it can reach.

Connectors in Claude Cowork handle this. Claude is more powerful when it works directly with your systems, and a connector is what you add to let it use a given tool. The rule is one per tool: Kenji adds a connector for each tool he wants Claude to use, so three tools mean three connectors. He controls permissions and access.

Files on his own machine take a different route. For those, he gathers them in a folder and gives Claude access to it in the Claude desktop app.